# How to attach a Claude Tag Bundle to Slack

In the Claude platform's beta organization API, the Attach Bundle endpoint connects a Claude Tag Bundle to a Slack channel or a Slack workspace. Such an attachment is represented by a Bundle Target. These steps cover the call and its conditions.

**1. Pick a destination that accepts a Bundle.** Channels and workspaces qualify. A Slack group direct message does not take a Bundle, and an attempt to attach one there is answered with 400.

**2. Confirm that the destination is set up.** The channel or workspace must be set up before the request is sent. Attach Bundle never sets a channel up on your behalf.

**3. Use the form that matches the destination.** The API's `BetaClaudeTagBundleTargetCreate` type takes one of two forms. One is `BetaClaudeTagSlackChannelBundleTargetCreate`, named for a Slack channel, and the other is `BetaClaudeTagSlackWorkspaceBundleTargetCreate`, named for a Slack workspace.

**4. Send the request.** Put the Bundle's identifier in place of `{bundle_id}`:

```
POST /v1/organizations/claude_tag/bundles/{bundle_id}/targets
```

**5. Know what a second attempt does.** When the Bundle is already attached to the channel or workspace in the request, the endpoint returns the Bundle Target that already exists. If you are unsure whether an earlier attach went through, sending the same request again hands back that existing Bundle Target in the case where it did.